**How to Start Using the Bird Plugin with Claude**

The Bird plugin, listed in the Claude marketplace, gives Claude the ability to send email, SMS and WhatsApp messages, make calls, verify users and manage an agent's inbox. Bird's own phrase for what it offers is "the communications infrastructure AI agents operate." These steps follow Bird's description of getting started.

1. **Try the features that need no account.** Before connecting, you can have Claude grade any domain's live email authentication, analyze email headers and DMARC reports, or search Bird's docs. Bird says none of these three requires a Bird account.

2. **Connect by signing in with Bird.** The sign-in happens at the moment you connect. For that reason, you have no API key to paste and no secret is left sitting in a config file.

3. **Know what access Claude has.** Claude receives only the permissions you already hold in Bird. If you want to withdraw them, you revoke them from your Bird profile.

4. **Make a first request.** Bird's suggested opener is: "Send me a test email and tell me the moment it's delivered."

5. **If you are building an agent, use the agent version.** For builders, Bird proposes a different prompt: "Claim yourself an email address and reply to whatever arrives."